Dmitri administers business applications for a manufacturing company, where IT decides access to every one of them. Teams want to connect AI clients to the inventory and purchasing systems through Model Context Protocol (MCP) servers. He needs purchasing limited to authorized staff, and he wants to grant or remove access from one admin screen.

His situation matches three of the cases for MCP's Enterprise-Managed Authorization extension (`io.modelcontextprotocol/enterprise-managed-authorization`). The first is deploying MCP in a corporate environment where IT manages access to all business applications. The second is making sure that only authorized employees reach specific MCP servers. The third is adding or revoking access to MCP servers from a single admin console.

The extension works through the company's existing identity provider (IdP), which handles corporate logins. Dmitri configures the approved servers and their access policies there, in the identity management tools he already uses.